**Q: I've built sensitivities in Excel for years and always use Data Tables. I take it the dcf-model skill does the same?**

It does not. The dcf-model skill in Anthropic's anthropics/financial-services repository specifies that its three sensitivity tables are simple 2D grids, and it rules out Excel's "Data Table" feature by name. Every cell holds a formula, and that formula must perform a full discounted cash flow (DCF) recalculation for the specific combination of assumptions the cell represents. All 75 cells are to be populated programmatically using openpyxl in Python. The skill uses openpyxl when generating a standalone .xlsx file; inside a live Excel session it calls for Office JS instead, with the same principles, including the sensitivity table loops.